**Two paths into the Model Context Protocol**

The Model Context Protocol (MCP), an open standard that defines how LLMs communicate with external systems, can be approached in two ways, according to Anthropic's article of October 31, 2025. One path is to use the pre-built Connectors in Claude. The other is to build custom MCP connections. Anthropic says the choice between them depends on a person's needs.